Workload authorization grants, the beta feature with which a self-hosted Claude Managed Agents server gets an OAuth access token for each agent, have prerequisites on the deployment. Every server must run the latest release. The deployment needs an issuer and signing key that no other deployment uses. You also need an authorization server that fits, or the open-source server Keycloak with extra setup, plus an API client that points at your server.